A cron entry that fires every 15 minutes drives credential renewal in a language-practice app, and some schools' Claude requests fail now and then just before a run. The job calls Anthropic's full refresh sample for Linked billing, a feature of the Claude Platform OAuth beta.

That sample refreshes only when the customer's access token has less than 10 minutes left. In the Python version the margin is a constant:

```python
REFRESH_MARGIN_SECONDS = 600
```

A 15-minute schedule can skip that window, so the function must run for each customer more often than every 10 minutes.

The sample also holds a lock for each customer, from reading the stored tokens until the new ones are stored. Before the refresh token leaves the process, it marks the stored tokens `on_hold` (`onHold` in TypeScript, Java and PHP; `OnHold` in C# and Go), so that a crash can't lead to a second send.